An AI assistant can get a financial metric in two ways: it can pull the figure from a third-party endpoint, or the figure can be calculated from raw financial statements. One plugin in the Claude marketplace states that it takes the second route, calculating 200+ financial metrics transparently from the raw statements and making them available to AI assistants. That plugin is called Finance Toolkit, and the description is its listing's own claim.